On macOS and Linux, this command shows whether the Claude Code native installer placed a binary:

```bash
ls -la ~/.local/bin/claude
```

A symlink into `~/.local/share/claude/versions/` means the native install is there, and the path may instead hold your own custom launcher. `No such file or directory` means there is no native install, so install Claude Code unless you used another method, such as npm, Homebrew or a Linux package manager. If the file exists but `which -a claude` lists neither it nor `~/.local/share/claude/bin/claude`, verify your PATH.